**How to rewrite a product listing under the `seo-ai-visibility` catalog refresh**

These steps follow the instructions that the `seo-ai-visibility` skill, in Anthropic's Small Business plugin, gives Claude for rewriting store products.

1. Read the shared voice profile first. Product copy conveys the store's voice as much as its email does.
2. Write the title as what the product is, followed by the distinguishing detail. Add brand, model, size and material where a buyer cares about them. A passing title uses plain terms, stays under about 70 characters, and is not a bare SKU or a pile of keywords.
3. Open the description with one sentence on what the product is and who it is for. Continue with specifics: dimensions, compatibility, what is in the box and how long it lasts. End with anything genuinely distinguishing.
4. Check the description against the passing standard, which is at least a few real sentences that explain what the item is, what it fits, what is included and what sets it apart.
5. Trace every product fact. Dimensions, materials, compatibility, certifications and country of origin must come from the existing product data or from the owner.

The skill's sample description reads:

```
MERV 13 pleated filter for standard 20x25x1 furnace and AC returns. Catches
pollen, dust, pet dander, and smoke particles down to 0.3 microns — the
grade most allergy sufferers want. Six filters, about a year of coverage
at the recommended 60-day change. Fits most residential systems built
after 1995; measure your existing filter before ordering.
```

When a fact in step 5 is missing, Claude is not to guess. It writes around the gap and flags it with a note such as "compatibility list needed for 14 products". The stated reason is that a wrong compatibility claim generates returns.